At 3 a.m. every night, a job reorganizes the route notes for a courier firm's drivers while the whole office is asleep. Its developer planned a small loop that says yes whenever the agent stops to ask.

That loop is the wrong design for Claude Managed Agents (beta, header `anthropic-beta: managed-agents-2026-04-01`). The permission policy for the built-in agent toolset can be set in `default_config`, the default settings of the `agent_toolset_20260401` entry sent to `POST /v1/agents`:

```json
{
  "type": "agent_toolset_20260401",
  "default_config": { "permission_policy": { "type": "auto" } },
  "configs": [
    { "name": "web_fetch", "enabled": false },
    { "name": "web_search", "enabled": false }
  ]
}
```

Under `auto`, a tool call can pause and wait for approval. When nobody is watching the run, as in this overnight job, the answer to send is `deny`. Answering `allow` to every paused call is never appropriate, so the developer's loop should refuse instead of approve.